Backup scripts at a greenhouse operator list Kubernetes objects by name, and those names date from the first install of its irrigation-planning agent on self-hosted Claude Managed Agents 0.15.0. The maintainer wants the scripts to keep working after the next upgrade.

The `earlierNames` setting in the server values file covers this. Releases 0.15.0 and earlier used `cma-onprem` where later releases use `cma-server`, so the setting concerns deployments first installed on one of those releases. With the value below, the objects hold on to their earlier names through every upgrade:

```yaml
earlierNames: true
```

Two names sit outside its reach: the `cma-server` namespace and the `cma-server-image` image. Script lines that refer to either of them are unaffected by this setting.